A total of 528 API reference pages were captured when Zoom's documentation for the Meeting SDK for macOS was crawled, alongside 45 pages from the docs. The API reference capture is therefore much the larger of the two. Both numbers appear under the heading "Crawl Coverage Snapshot" in the macOS Reference Map, a reference file of the Zoom plugin for Claude, which is partner-built and published in anthropics/knowledge-work-plugins.